**I left Claude Desktop open all day, and now it says "Your session has expired." Is my install broken?**

Your install is fine. On a device connected to Claude for Government, a **Sign in again** button paired with a message such as **Your session has expired** or **Couldn't verify your sign-in** means that your Claude for Government session ended. The explanation is the same when a computer that was already set up opens straight to the sign-in screen. Sign in again to continue. An open app window does not by itself keep the session alive, so leaving Claude Desktop running all day does not prevent this message.